Every email sent or received can update a record of interactions with contacts under the design spec for the anthropics/claude-agent-sdk-demos email agent, the UI State and Components Specification. The update comes from `contact-tracker-listener.ts`, and the data starts as `{ contacts: {} }`. It is shown as an interaction timeline, a frequency heatmap or a relationship graph. Actions add a note to a contact, set a follow-up reminder, or change a contact's importance level. The TypeScript example is named the Contact Relationship Tracker, and its state ID is `contact_tracker`.